**Any way to fetch all our Anthropic organization webhook endpoints in one HTTP request instead of looping?**

Raise `limit`. `GET /v1/organizations/webhooks` returns at most 20 endpoints by default and as many as 100 when you set `limit`. Since an organization can have up to 32 organization webhook endpoints, `limit` set to 100 covers all of them.

With a smaller page size, look at `has_more` in the response. When it's `true`, request the next page by passing the response's `last_id` as `after_id`. An organization without endpoints gets an empty list:

```json
{
  "data": [],
  "has_more": false
}
```

This Admin API request belongs to the organization webhooks beta on the Claude API, so include the `anthropic-beta: webhooks-2026-10-07` header.